A developer's ad checker stores every yes-or-no question as true or false. When the fine print on a banner is too blurry to read, the system records "false" and rejects an ad that a person should have looked at.

The Claude Cookbook guide "Content policy enforcement with Claude" avoids this by making schema fields nullable on purpose, because "couldn't tell" is a legitimate answer. The ad schema in its Python notebook, which lists the fields Claude extracts, includes:

```
apr_disclosed                      boolean | null
depicted_person_apparent_minor     boolean | null
```

The model-free rule engine uses three-valued logic and treats null differently from false. Missing values evaluate to unknown, and a rule that would fire but can't be confirmed yields `needs_review` instead of a confident verdict. The field names come from the guide's synthetic example and don't represent real advertising requirements.